Kenji's recipe server remembers the last dish anyone asked about in a global variable, so that a follow-up call like "scale it for six" can leave the dish out. The shortcut assumes that each call continues the one before it.

That assumption conflicts with the Model Context Protocol (MCP). Specification 2026-07-28 defines MCP as a stateless protocol, meaning that each request carries everything needed to process it. A server handles every request on its own terms and should infer no state from earlier ones, even when they arrived over the same connection or stream.

Kenji should delete the global variable and have the scaling request name the dish itself. If some state truly has to outlive one call, MCP requires an explicit identifier for it, passed by the client on each request.